# Risk register for an eval-driven Claude cost-reduction project

Scope: a search over cells (model tier × effort level) for the cheapest Claude configuration that holds quality. The incumbent is the latest promoted cell above the quality floor, c* is its cost, and the noise bar is the spread across baseline repeats. The walk cannot run without four controls, listed as C1 to C4.

**Risk: the bar is chosen to fit the results.**
C1: pre-register the floor and its rationale before round 1. The baseline's best repeat is one option; the baseline mean read afterwards is not allowed. In one measured migration the floor sat above that mean, since one repeat landing at or slightly under the mean is equally likely to be below baseline and cannot count as parity.

**Risk: a lucky pass becomes the incumbent.**
C2: require n >= 2 runs before promoting a cell near the floor. This is the expensive error.

**Risk: an unlucky fail pushes the walk onward.**
C3: re-test any fail within the noise bar of the floor before stepping right. The impact is smaller, one cell of extra effort.

**Risk: cells are kept or dropped on bad cost estimates.**
C4: treat pruning as calibrated deferral. Set a cell aside only on a projection built from the tier's token prices and a measured token profile matched to the candidate's effort. Priors alone do not qualify. One measured program's early projections ran about 2× optimistic, and optimism under-prunes, leaving in cells that belonged on the deferred list. Keep that list and re-admit cells if the projections recalibrate.